**Multi-inflow swaps in the tres-asc845-swap-reprice-skill**

The tres-asc845-swap-reprice-skill, from the TRES Finance plugin for Claude Code, uses a proportional formula when a swap has many inflows, whether it has one outflow or many. It finds the gap between outflow and inflow fiat totals and adds to each inflow a share based on its token amount. The many-to-many form is:

```
totalOutflowFiat = sum(outflow.fiatValue for each outflow)
totalInflowFiat = sum(inflow.fiatValue for each inflow)
difference = totalOutflowFiat - totalInflowFiat
totalInflowTokens = sum(inflow.amount for each inflow)
for each inflow:
    tokenProportion = inflow.amount / totalInflowTokens
    inflow.newFiatValue = inflow.fiatValue + (difference * tokenProportion)
```